After an intake at a law school clinic, the choice of what happens next belongs to the lawyer. Claude's part is to lay out the options as a decision tree of next steps and stop there. That closing tree is required by `/legal-clinic:client-intake`, the intake skill of the legal-clinic plugin in Anthropic's claude-for-legal repository, and its form comes from the `## Outputs` part of the plugin's CLAUDE.md.